**Support reply: "My file download returns 404, but the file exists"**

Thanks for the details. You run code in a `limited` cloud sandbox on Claude Managed Agents (beta, header `managed-agents-2026-04-01`), and the API key in that code belongs to your sister team's organization rather than the organization of the session.

That ownership explains the status code. When the key comes from another organization, file upload and download requests from a `limited` sandbox return 404. The rest of the Files API answers 403 for such a key, so two different codes from the Files API can share one cause.

Expect the same key to fail elsewhere. Messages API, Message Batches API, Models API and similar requests return 403 when another organization owns the key. Switching to a key from the session's organization avoids those errors, with one Messages API exception: a request that redeems a fallback credit fails with any key. It returns 400 for the session's organization and 400 or 403 for another.

The restricted calls come in two groups. Some fail no matter which organization owns the key, and a further set fails only with another organization's key. The published lists don't cover every call that the API rejects, so a call's absence from them is no promise of success.

You also mentioned that the same script still works in a colleague's sandbox. The errors above reach sandboxes in stages from December 14, 2026, so one sandbox can see them before another. Your colleague should move these calls out of the sandbox now, even though they succeed.